A storage request is waiting for sign-off at a brewery group. The infrastructure engineer who supports a Claude-based batch-notes assistant was told that access from Anthropic had been granted, and he assumed that provisioning a bucket came next. His manager asks whether it's needed at all.

The answer depends on which offering the company uses. On Claude Platform, one set of terms covers both Enterprise Frontier Safeguards (EFS, in beta) and Enterprise Data Controls, and access is in place when the Claude Console's **Programs** page shows **Configure**. From there the paths split:

- **EFS:** the next step is to add cloud resources, as the EFS setup guide describes.
- **Only Enterprise Data Controls:** the company doesn't need its own storage bucket.

If the brewery uses only Enterprise Data Controls, the engineer can withdraw the request.